`entra_sso=1` is the manifest setting that makes Azure admin consent for Entra SSO (single sign-on) necessary in the Claude Office add-in. According to the consent command of the claude-for-msft-365-install plugin, that consent is needed only when the setting is present. Gateway and Vertex setups with org-wide config don't use Entra, so they can skip the step. An organization that sets `graph_client_id`, which names its own Entra app, is also outside this procedure and manages consent directly on that app.